**Can we let people submit skills to our Claude org library but have someone approve them first?**

Yes. Set Publishing to "Requires review" in Organization settings > Plugins & skills, on the Policy tab. The Publishing setting controls whether users can publish to the org library, and it has three values:

- **"Off":** users cannot publish to the org library at all.
- **"Requires review":** each submission must be approved by an owner, or by anyone whose role has Libraries set to "Can manage".
- **"Open":** users publish freely.

With "Requires review", approval is therefore not limited to owners. Anyone holding a role with Libraries at "Can manage" can approve a submission as well.